**Quarterly Themes roadmap format**

Quarterly Themes is a format described by the roadmap-update skill in Anthropic's Product Management plugin. It organizes the roadmap around 2-3 themes per quarter. Each theme is a strategic area of investment, such as "Enterprise readiness", and should map to company or team OKRs (Objectives and Key Results). Specific initiatives are listed under each theme. The skill says the format makes it easy to explain why the team is building what it builds, and recommends it for showing strategic alignment, planning meetings and executive communication.